A trailing slash changes the meaning of an entry in `git.allowed_push_refs`, the list of branches that agents can push to on a self-hosted Claude Managed Agents server. `refs/heads/bots/` allows every branch under that path, while `refs/heads/bots` allows that one branch. All entries sit under `refs/heads/`. The setting has no default, and agents can't push until it is set. Its environment variable is `CMA_GIT__ALLOWED_PUSH_REFS`. Whatever the list contains, the server refuses a push that deletes a branch or changes anything other than a branch, such as a tag.